**Putting an object inside a Ruby input schema**

When one field needs to carry a whole object, say an airport with both a code and a name, define that object as its own schema class and use the class name where a type goes. The Anthropic Ruby SDK supports this as nested models: any subclass of `Anthropic::BaseModel`, its input schema base class, can be a field type within another one.

```ruby
class Airport < Anthropic::BaseModel
  required :code, String, min_length: 3, doc: "Airport code (e.g., JFK)"
  required :name, String
end

class FlightSearch < Anthropic::BaseModel
  required :origin, Airport
end
```